**Q: Static API key for Claude Desktop SSH sessions so turns don't die when laptops sleep. Any catch?**

It works if your provider supports a static API key or bearer token on a remote host: the Claude Code engine can keep making model requests through the disconnect until the provider or gateway stops accepting the key. The main catch is that it's shared. Every user who receives the same configuration uses that one key, so revoking it stops model requests for all of them. The key also stays on each host where a session was started, and a copied key keeps working until it expires or is revoked. A longer-lived token from a credential helper is the preferred option, because it still expires.